Elena is developing a Claude Code mod, plugin code that hooks session events, which shortens long attachments. She edits her trimming rule, resumes an earlier session to test it, and sees the attachment shortened the old way. Her hook was never asked.

This follows from Claude Code 2.1.333 (November 30, 2026), which changed `prompt.attachment` hooks. A resume now reuses a hook's earlier rewrite or leave-out of an attachment without asking again. There are two exceptions: a new mod hooks it, or the mod makes this call:

```
$.ui.invalidate('prompt.attachment')
```

Elena calls it when her rule changes, so that the hook is asked again and the earlier decision is not reused. When the rule is unchanged, she lets the resume reuse the earlier result.